Base input tokens, 5m cache writes, 1h cache writes, cache hits and refreshes, and output tokens are the five billing categories in Anthropic's Claude model pricing. Each is priced in USD per MTok, which means per million tokens. The two write categories cover putting a prompt prefix into the 5-minute or the 1-hour prompt cache. The hits-and-refreshes category covers reading a prefix back from the prompt cache, an operation that also refreshes it, so a single rate applies to both.